# Comparison: tool use system prompt sizes for Claude Sonnet and Claude Haiku

Teams weighing Sonnet against Haiku on the Claude API can compare one fixed cost directly: the system prompt that the API adds to enable tool use when a request provides at least one tool. The table covers the Sonnet and Haiku models that have two listed counts, one for a `tool_choice` of `auto` or `none` and one for `any` or `tool`.

| Model | `auto`, `none` | `any`, `tool` | Difference |
| :-- | :-- | :-- | :-- |
| Claude Haiku 5.5 | 286 | 406 | 120 |
| Claude Sonnet 5 | 354 | 474 | 120 |
| Claude Sonnet 4.6 | 497 | 589 | 92 |
| Claude Haiku 4.5 | 496 | 588 | 92 |
| Claude Sonnet 4.5 | 496 | 588 | 92 |
| Claude Sonnet 4 | 313 | 315 | 2 |

The second count exceeds the first in every row, and that holds for all models with both figures listed. The size of the gap varies, from 2 tokens on Claude Sonnet 4 to 120 on Claude Sonnet 5 and Claude Haiku 5.5.

Several rows match an Opus model. Claude Haiku 5.5 has the same counts as Claude Opus 5. Claude Sonnet 4.6 matches Claude Opus 4.6. Claude Haiku 4.5 and Claude Sonnet 4.5 match Claude Opus 4.5. Claude Sonnet 4 matches Claude Opus 4.1 and Claude Opus 4.

Availability limits some of these models. Claude Sonnet 4.5 is retired, except on Amazon Bedrock (bedrock-runtime). Claude Sonnet 4 and Claude Opus 4 are retired, except on Claude Models on Google Cloud (Google managed). Claude Opus 4.1 is retired, except on that Google Cloud offering and on Bedrock.